**Q: I'm setting up Claude for a group and handle our IT. What admin tooling do Team and Enterprise have in common, and could individual plans cover any of it?**

Claude's Team plan and both Enterprise plans share these controls: single sign-on (SSO), domain verification, restricting org creation, central billing and administration, admin controls for remote and local connectors, and enterprise deployment for the Claude desktop app. They also share usage analytics, organization-wide skills deployment, the ability to set org instructions, and spend controls.

Individual plans can't stand in for that. On Claude's pricing page, Free, Pro, Max and Ultra are marked "No" for every security and administration feature listed for them, including SSO, central billing and usage analytics. They also have no organization-level spend controls.